**Checking whether a plugin's skills change Claude's output**

To learn whether a plugin's skills make a difference, a developer needs a baseline: what Claude produces when the plugin isn't there. Real prompts supply the test material. The developer runs the skills on those prompts, sets the results beside Claude's output without the plugin, and compares the two. This with-and-without comparison belongs before submission to the Claude plugin directory, because the directory's validation and scan won't measure whether the plugin helps anyone. In Claude Code, `claude plugin eval` runs it for the whole plugin.